**Claude apps gateway: the three authentication checks**

Claude apps gateway is a self-hosted service through which developers sign in to Claude Code with a corporate identity provider. Before an operator shares a new gateway with developers, three checks confirm that it can authenticate a real user:

1. Fetch the discovery document.
2. Request a device authorization.
3. Complete the browser sign-in.

The first two use curl against the gateway's public URL. In Windows PowerShell, run them with `curl.exe`, because the bare `curl` is an alias for `Invoke-WebRequest` and rejects the flags.

```bash
curl -s https://claude-gateway.internal.example.com/.well-known/oauth-authorization-server | jq
curl -s -X POST https://claude-gateway.internal.example.com/oauth/device_authorization | jq
```